**Choosing the cue for an event in a Claude Code theme**

To mark a finished turn with a sound in the Claude Desktop app's Code tab, a Claude Code mod (v2.1.329 or later) defines `cues.done`; it stays silent when the user stopped the turn or has another message queued. A failed turn uses `cues.error`. An arriving permission prompt or question uses `cues.ask`, the start of a tool call `cues.tool`, compaction of the conversation `cues.compact`, and an outgoing user message `cues.send`. Clicking bare background, outside any message, control, or panel, plays `cues.click`. All belong in the `sound` given to `$.theme.set`.

```javascript
cues: {
  done: {
    layers: [{ wave: 'bell', notes: ['C5', 'E5', 'G5'], step: 0.15, gain: 0.3 }],
  },
},
```